**Q: We just moved to a Team plan. I assumed Cowork starts emitting OpenTelemetry events on its own as soon as people use it. Where are they going?**

They aren't being exported at all yet. Cowork exports OpenTelemetry events only when an admin configures the OTLP endpoint, which is the URL of your OpenTelemetry collector. Having a Team or Enterprise plan makes monitoring available but does not start the export.

To turn it on, an admin goes to **Organization settings > Data and privacy**, finds the Cowork item under **Monitoring**, fills in the **OTLP endpoint** field with a URL such as `https://collector.example.com` along with the other fields, and saves. Start a new Cowork session afterward, since Cowork loads settings when a session starts and running sessions can keep the old configuration.